**Avoiding duplicate tool calls in a replayed transcript**

A rejected request is the result of sending Claude a transcript in which one assistant message and its tool calls appear twice. The mistake is easy to make after an iteration limit is hit, since the last assistant message and its tool results are in the history by then. For that reason the Claude Cookbook zoom-tool recipe appends the runner's final message (`final`) only when the history does not end on a `user` message. The behavior belongs to `client.beta.messages.tool_runner` in the Anthropic Python SDK, and the check reads:

```python
if not (transcript and transcript[-1]["role"] == "user"):
    transcript.append({"role": "assistant", "content": final.content})
```